Finding what the assistant wrote during a Claude Code run in GitHub Actions means looking at two levels of the log. At the outer level, the SDK records events distinguished by a `type` field, such as `assistant` or `result`. One level down, an assistant event's `message.content` array contains blocks, and those of type `text` hold the words. This JSON log is the file that `anthropics/claude-code-base-action` points to through its `execution_file` output. A check for a usable assistant event, from the README's example script:

```js
if (entry?.type !== 'assistant' || !Array.isArray(entry.message?.content)) {
  continue;
}
```